**I'm new to the Model Context Protocol community, and "lazy consensus" sounds like a strange name for a decision process. Why would MCP groups pick it as their default?**

The reasons were practical. SEP-2149, the MCP group governance and charter template proposal created 2025-01-15, chose lazy consensus because it lets groups decide routine matters efficiently and reduces meeting burden. The method runs on an announcement and a deadline, and that structure also documents what was decided.

Lazy consensus was not meant to cover everything. SEP-2149 kept voting for contested or high-impact decisions, and it preserved blocking rights for substantive concerns. The SEP has Final status, which means it records the design as accepted and does not track changes made afterward.